**I keep seeing "200 plugins" for Claude Tag. Is that per Bundle, per request, or per session?**

Claude Tag has two separate limits that share the number 200, one per request and one per session.

The request limit covers distinct IDs in a Claude Tag API call that adds a plugin to a Bundle (the API is in beta, for Claude Enterprise organizations only). Going over returns `400` with `plugin_limit_exceeded`. A longer list can still be sent back unchanged or shortened.

The session limit counts the plugins that a session loads across all of its Bundles combined. At 200, the session loads no more. Three Bundles with 80 different plugins each would pass the request limit, yet a session that uses all three would stop loading at 200 of the 240.